An insurance-quote gatherer lets Claude fill in carriers' web forms. In one response Claude asked to open a quote page, click a field and click Submit. The page never opened, the developer's loop ran both clicks anyway, and they landed on the previous carrier's site.

The browser use tool has a rule for this case: once a call fails, the later calls from the same turn are not executed. It binds any loop written by hand around a driver, which is the developer's subclass of `BetaAbstractBrowserToolset20260801` from the beta browser toolset in Anthropic's Python and TypeScript SDKs.

Stopping execution does not mean going silent. Every skipped call still gets its own `tool_result`, with `is_error` set to true, the call's `toolset_name`, and the content `Not executed: an earlier action in this turn failed.` In the quote example, Claude receives three results: the navigation error and two skipped-call answers.